An event-planning agent books venues and caterers through tools on Claude Sonnet 5.5. Its developer resends declined requests to Claude Sonnet 5, copying this field along, and also hopes to redeem fallback credit by sending a credit token:

```json
{"thinking": {"type": "between_tools"}}
```

Only Claude Sonnet 5.5 accepts the `between_tools` type, so the copied field can't stay. The retry has two options: leave `thinking` out, or set a type that the fallback model accepts.

The choice decides what happens to the token. Changing the type loses it. Omitting `thinking` keeps it, but only if the refused request sent `server-side-fallback-2026-07-01`. To preserve the credit, the agent should send `server-side-fallback-2026-07-01` on its original Sonnet 5.5 requests and delete `thinking` entirely from the retry on Sonnet 5.